Two clients can call the Claude API about the same OpenTelemetry destination and see different field names, for example `delivery_health.last_error` in one response and `delivery_health.traces.last_error` in the other. The first client is getting beta names, perhaps because it runs an SDK or CLI version released during the beta, and its requests continue to work. The second gets the new names. What separates them is that only the first sends `anthropic-beta: telemetry-destinations-2026-08-11`.